**A retry mirrors the state the MCP server sent**

Returning exactly what the server provided, and adding nothing when it provided nothing, is the duty of an MCP client that retries a request under the 2026-07-28 specification. If the server's input-required response held a state string, the retry has to repeat that string without any change. If the response held none, supplying one is prohibited. The string is the `requestState` field of `InputRequiredResult` in Multi Round-Trip Requests (MRTR).